**Q: I thought `clusterCIDRs` was an allowlist, so I was about to add ranges I want sandboxes to reach. Wrong? This is self-hosted Claude Managed Agents on GKE.**

It works the other way around. In `cma-values.yaml`, `egress.clusterCIDRs` names cluster addresses to block when sandboxes have public internet access. The typical entry is the cluster's API endpoint, which usually has a public address:

```yaml
egress:
  mode: publicInternet
  clusterCIDRs:
    - 203.0.113.10/32   # the cluster's API endpoint
```

Print yours with `gcloud container clusters describe my-cluster --format 'value(endpoint)'`, substituting your cluster's name. The sandboxes chart blocks `10.0.0.0/8`, `172.16.0.0/12`, `192.168.0.0/16`, and `100.64.0.0/10` by itself. Add a pod, service, or node range only when it falls outside those four. Note that `publicInternet` still lets sandbox code send readable data to the internet.